**Session error event on a Managed Agents stream (Java): bail out or keep reading?**

Keep reading. In Claude Managed Agents, work can stay open after a session error, so an error event is no reason to leave the loop. Report it and carry on. A terminated event is different, and it should end the loop. In the Anthropic Java SDK the two checks are `isSessionError()` and `isSessionStatusTerminated()`:

```java
for (var event : stream) { // direct iteration: Java SDK 3.3.0+
    if (event.isSessionError()) {
        System.out.println("\n[Error]");
    } else if (event.isSessionStatusTerminated()) {
        break;
    }
}
```

The `stream` here is the result of `client.beta().sessions().events().streamStreaming(session.id())`. A full loop has one more exit: an idle event whose stop reason is anything other than `requires_action`.